Turning finished test runs into something a user can review takes five actions, and they wait until every run has completed. Grading of each run comes first, aggregation into a benchmark second, and an analyst pass third. Launching the viewer is the fourth action, and the fifth is telling the user where to look at the results. In the skill-creator skill from Anthropic's claude-plugins-official repository, which guides Claude through building and testing skills, this sequence makes up Step 4 of running and evaluating test cases.